The team behind a language-learning app is drawing up a who-can-do-what table for a customer's own Amazon S3 bucket and is stuck on one row: the identity that deletes review files. In the Terraform setup file for Enterprise Frontier Safeguards (EFS) on Claude Platform, this is `anthropic-efs-review-removal`, a source identity (purpose label) used with the review role.

Two statements grant it S3 access. `ReviewRemovalListsVersions` allows `s3:ListBucketVersions`, and `ReviewRemovalDeletesVersions` allows `s3:DeleteObjectVersion`, both under `review-cases/*`, `review-summaries/*` and `review-notices/*`. The role's other S3 statements, for `s3:PutObject`, `s3:GetObject` and `s3:ListBucket`, each shut it out with this condition:

```hcl
StringNotEquals = { "aws:SourceIdentity" = "anthropic-efs-review-removal" }
```

The table row therefore reads: list and delete versions in three prefixes, with no object writes, no object reads and no `s3:ListBucket`.